Help desk tickets are piling up for Kwame, who manages desktop software at an engineering firm. Staff on Claude Desktop on third-party (3P), which works with the firm's own inference provider, want their old claude.ai chats. Some say Settings has no page for bringing them over. Others see a page with no button and a message that the option is turned off.

Both symptoms mean that the import wizard is still in its default state, which is off. Until an administrator enables it, Settings has no **Import & export** page, or the page has no **Import…** button and reports that import is turned off. Kwame turns it on in the managed configuration by setting `claudeAiImport` with `enabled` set to `true`. For history held in a claude.ai Team or Enterprise workspace, a workspace owner also has to have enabled member data export, which is off by default.